`browser_toolset_20260801` is the type of the single `tools` entry that turns on the browser use tool in the Claude API. It is an Anthropic-defined client toolset, so the one entry stands for a group of individual tools called members. Claude receives 27 members by default, among them `navigate`, `read_page`, `left_click`, and `screenshot`. Enabling the optional members adds four more.

```python
tools=[{"type": "browser_toolset_20260801"}]
```